Losing special optimizations is the risk of overriding HTTPS/SSL implementations in the Anthropic Java SDK, which is why most applications should stay on the system defaults. For an application that does need its own socket factory, trust manager or hostname check, the client builder accepts each one through `sslSocketFactory()`, `trustManager()` and `hostnameVerifier()`, shown here with placeholder arguments.

```java
import com.anthropic.client.AnthropicClient;
import com.anthropic.client.okhttp.AnthropicOkHttpClient;

AnthropicClient client = AnthropicOkHttpClient.builder()
    .fromEnv()
    .hostnameVerifier(yourHostnameVerifier)
    .sslSocketFactory(yourSSLSocketFactory)
    .trustManager(yourTrustManager)
    .build();
```